**Q: Four dated `web_fetch` type strings. What's the difference?**

Each string names a version of Claude's web fetch tool, which retrieves webpages and PDFs. From oldest to newest:

* `web_fetch_20250910` performs basic fetch.
* `web_fetch_20260209` offers dynamic filtering only.
* `web_fetch_20260309` offers dynamic filtering and cache bypass.
* `web_fetch_20260318` is the latest. It supports dynamic filtering and adds response inclusion control for agentic workflows.

Dynamic filtering means that Claude writes and runs code to trim fetched content before it enters the context window, and it works with Claude 4.6 and later models and Claude Mythos Preview. All four versions remain available, with one platform limit: Microsoft Foundry deployments hosted on Azure support only `web_fetch_20250910`.